**The message `<tool> isn't available, so its deferred call didn't run.`**

This text begins the `result` field of a Claude Code run when a session has a pending deferred tool call and that call's tool is unavailable. A deferred call is one that a `PreToolUse` hook paused with `"defer"` in a `claude -p` run. While the call remains pending, any prompt you send doesn't reach Claude, and the run exits with code 1. You then either run the call or drop it. Before v2.1.319, Claude Code answered the prompt without the tool's result and dropped the call.